**A WebSocket watch is refused or prompts despite an allow rule**

Claude Code may refuse a `Monitor` call that opens a WebSocket, or ask about it even though you have a `Monitor` allow rule. Look for a deny or ask rule that applies to all Bash commands, written `Bash` or `Bash(*)`. Replacing it with a narrower one like `Bash(rm *)` lets the watch proceed. For an ask rule or a deny rule added mid-session, this coverage exists from v2.1.319 onward.